Mid-outage, a DevOps engineer has dashboards, logs, recent commits and cluster state to check, and can only read one at a time. Anthropic's CI team splits that work among agents, as Sachin Malhotra described on August 18, 2026. Claude Tag kicks off a dynamic workflow in which an orchestration agent spins up executor subagents to investigate each dependency and source of truth. For his team these are Grafana, the log store, PagerDuty, GitHub, Kubernetes and Slack incident channels, all wired up via MCP Connectors. Claude can chase multiple leads in parallel, which helps reduce MTTR (mean time to resolution). The executors report their findings back to the orchestration agent, which synthesizes them into a coherent SITREP, or situation report.